Developers looking for a status field on a held-back server tool call will not find one in the Claude API. When Claude calls an Anthropic-run tool together with a tool the application runs, the only evidence that the server call is still waiting is an absence: the response contains no result block for it. Calls whose results are already present in that response are done and can be left alone. Detection therefore means scanning for a `server_tool_use` block whose `id` no result block answers.